**I'm fairly new to Claude Managed Agents. I've been looking for a way in PHP to see which files belong to one particular session. Where does that live?**

It lives on the beta files API of the Claude PHP SDK. Call `$client->beta->files->list` and scope it to your session:

```php
$files = $client->beta->files->list(
    scopeID: 'sesn_abc123',
    betas: ['managed-agents-2026-04-01'],
);
```

Two named arguments do the work. `scopeID` takes the session's ID, so replace `'sesn_abc123'` with the ID of your own session. `betas` is an array that carries the Managed Agents beta identifier, `managed-agents-2026-04-01`. The files are in the result's `data` property, so `$files->data[0]->id` is the ID of the first one, which you can pass to `$client->beta->files->download(...)`.